**Q: I'm building a little dashboard in TypeScript for an environment's self-hosted work. One panel should show the work itself and another the queue statistics. Which Anthropic SDK calls feed those?**

Two beta methods under `client.beta.environments.work` in the Anthropic TypeScript SDK cover your panels, and both take the environment's ID as the first argument:

```ts
client.beta.environments.work.list(environmentID, { ...params })
client.beta.environments.work.stats(environmentID, { ...params })
```

For the first panel, `list` calls GET /v1/environments/{environment_id}/work and returns a `BetaSelfHostedWorksPageCursor`. For the second, `stats` calls GET /v1/environments/{environment_id}/work/stats and returns a `BetaSelfHostedWorkQueueStats`. Watch the spelling when you annotate the results: the list type has the plural "Works", while the statistics type uses "WorkQueue".